An instructional coach opens a short ratio check that Claude made for one of her teachers and finds no publisher or research study named anywhere. She asks herself whether that is an omission. It is by design: the `k12-check-for-understanding` skill, one of Anthropic's agent skills for Claude for Teachers, carries a data-use guardrail.

Under it, curriculum guidance and misconception data may shape item design and the wording of next steps, but only internally. The skill's rule reads: "No curriculum, publisher, or research-source attribution appears anywhere in either file or in any chat message." The two files are the student check and the teacher guide. The guardrail also requires original items, so Claude is told never to reproduce retrieved student-facing text, contexts, or teacher notes verbatim.